**Q: Did moving to AWS fix Capitec's engineering problems, or was something still wrong afterwards?**

It fixed one of them. Capitec, the South African bank, had built its systems to serve perhaps five or ten million clients comfortably, and they ended up carrying 26 million. Rebuilding on Amazon Web Services (AWS) ended the run of month-end outages. Support still consumed most of the engineering team's time, however. In Anthropic's Claude case study, Group CIO Andrew Baker said, "Seventy percent of our time was audits, support, uptime, what happened to this." He added, "And then we would try and do a day a week worth of product development."